A travel site's hotel pages are showing the wrong translations: the seaside inn has the text meant for a ski lodge. The developer submitted all the descriptions to Claude together from Rust, then paired the first answer with the first hotel, the second with the second, and so on.

Position is the bug. Results from the Claude Message Batches API arrive in any order, so they must be matched to requests by `custom_id`, the label attached to each entry at submission. In the Claude API Rust SDK, she sets it when building a request, with `id` as the hotel's own key and `params` as its `BatchCreateRequestParams`:

```rust
BatchCreateRequest::builder().custom_id(id).params(params).build()
```

She reads it back from each result line and uses it to find the hotel:

```rust
let mut results = client.messages().batches().results(&batch.id).await?;
while let Some(line) = results.try_next().await? {
    let id = line.custom_id;
    // update the hotel whose key is id
}
```